**Is there an SDK method for pushing a Sign in with Claude authorization request, or do I assemble the HTTP call by hand?**

No SDK covers `auth.claude.com`, so you call it over HTTP: `POST https://auth.claude.com/v1/oauth/par` with a JSON body. A typical Python body has three literal values, and the rest come from your app or the current sign-in attempt:

```python
body = {
    "response_type": "code",
    "client_id": CLIENT_ID,
    "redirect_uri": REDIRECT_URI,
    "scope": "openid email",
    "state": state,
    "nonce": nonce,
    "code_challenge": code_challenge,
    "code_challenge_method": "S256",
}
```

A back end that authenticates with a client assertion adds `client_assertion_type` and `client_assertion` to that body, while a public client leaves them out. Pass the dictionary as `json=body` to `httpx.post`. The endpoint is part of a beta, so its parameters can change.